**How to use the list-then-calculate tools on LSEG's LFA MCP Server**

Several curve and swap tools on the LFA MCP Server, which supplies the LSEG Financial Analytics Plugin in Anthropic's anthropics/financial-services repository, work in two steps. The first call finds what is available and the second produces the numbers.

1. **Government yield curves.** Call `interest_rate_curve` to list the available curves, then call it again to calculate curve points. The results include par rates, zero rates, discount factors and forward rates.
2. **Inflation breakevens.** Search `inflation_curve` by country or currency, then calculate breakeven rates and real yields. This tool sits beside `interest_rate_curve` in the Interest Rate Curves category, whose placeholder is `~~ir-curves`.
3. **Credit spreads.** Search `credit_curve` by country and issuer type, such as Corporate, Sovereign or Agency, then calculate the spread term structure. Its category placeholder is `~~credit-curves`.
4. **FX forward points.** List the curves with `fx_forward_curve` (placeholder `~~fx-curves`), then calculate forward points across all standard tenors. A tenor is the length of time to a contract's maturity.
5. **Interest rate swaps.** Ask `ir_swap` to list templates by currency or index, then price swaps at the tenors you specify. It returns par rates, NPV (net present value) and DV01, the value change for a one-basis-point rate move.

When the need is a single FX quote rather than a whole curve, the `~~fx-pricing` tools fit better. `fx_spot_price` returns mid, bid and ask rates for an ISO currency pair, and `fx_forward_price` returns forward points, outright rates and carry for a specific tenor or date.